Consistent outputs are the goal when Canva's designers and product managers keep their product design styles, principles and philosophies in reusable AI workspaces. These serve as design knowledge repositories, and Samantha Garrett, head of Canva's internal AI Solutions team, said people from non-design backgrounds can now express concepts "in a completely new way." Anthropic's customer story about Canva names the feature that holds this context: Projects in Claude.